**Who decides what to do with a refuted finding?**

The orchestrating model does, not the harness code. In Anthropic's Python orchestration mode example for the Claude API, a second wave of verifier subagents tries to refute each subtask result, yet a finding ruled `refuted: <why>` is returned just like a confirmed one. For the second subtask, the output shows `[agent 2: task]` with the result, then `[verify 2]` with the verdict. One string holds every such pair, assembled and returned by `run_workflow`.

```python
for index, (task, result, verdict) in enumerate(zip(subtasks, results, verdicts))
...
return joined, False
```